**How to edit a customer reply to the /draft-response style rules**

These steps apply the writing style rules of /draft-response, the response-drafting skill in Anthropic's customer-support plugin (anthropics/knowledge-work-plugins).

1. Put verbs in the active voice. Write "We'll investigate" in place of "This will be investigated", and remove passives that dodge ownership, such as "Mistakes were made".
2. Check the pronouns. "I" marks a personal commitment and "we" marks a team commitment.
3. Attach a name to each assigned action, as in "Sarah from our engineering team will...".
4. Replace relative time with specific dates and times. The skill's example swaps "in a few days" for "by Friday January 24".
5. Use the customer's terminology instead of internal jargon, and cut buzzwords such as "synergy", "leverage" and "paradigm shift".
6. Delete sentences that shift blame to other teams, systems or processes.
7. Strip unnecessary caveats and hedging that undermine confidence.
8. Break a long response into parts with headers or bullet points.
9. Count the exclamation marks. The limit is one per email, if any.
10. Trim the CC list to the people who need to be in the conversation.

When the recipient is frustrated or has escalated, the skill adds four adjustments on top of these rules. The reply shows extra empathy and acknowledgment, response times become urgent, the action plan is concrete and contains specific commitments, and feedback loops are shorter. Steps 3 and 4 help with the third adjustment, because a named person and a calendar date make a commitment specific.